Expect to re-authorize MCP servers and type in plugin secrets again after you return a Claude Code login to the encrypted macOS Keychain. The move works by signing out and back in, and signing out clears credentials such as the login, saved MCP server logins, and plugin secrets from the Keychain as well as from the plaintext `~/.claude/.credentials.json` file. Wait until the Keychain accepts writes. The sequence is then `/logout`, followed by `claude` and a fresh login.